A contract summarizer sends very long documents to Claude and gets short summaries back. Its throttling code, written in mid-2024, adds prompt tokens and reply tokens into one running total per minute and compares that sum with a single ceiling.

That design no longer matches the Claude Messages API. On November 20, 2024, the single tokens per minute rate limit was replaced by two limits: input tokens per minute, covering what is sent to Claude, and output tokens per minute, covering what Claude generates. The developer should keep two counters and check each against its own limit. With long inputs and brief outputs, the input counter is the one this product should watch most. Current API rate limits appear in the Rate Limits tab of the Developer Console.